**When a Managed Agents turn fails partway through, my map of in-progress previews keeps stale entries forever. What should trigger cleanup?**

Clean up on `span.model_request_end`. Your code probably removes an entry only when the buffered `agent.message` with the matching `id` shows up. That works on normal turns, but in Claude Managed Agents (beta) a turn that errors or is interrupted may never deliver the buffered event, which leaves the live preview (the text collected from `event_delta` events) unreconciled.

`span.model_request_end`, the event marking the end of model inference, still arrives in those cases. When you see it, close any preview on that connection that hasn't been matched to a buffered message. Don't treat the partial text as final.